**Where the phone alert preference is stored**

Tomás, a freelance web developer, never wrote anything about phone alerts in his Claude Code settings. He wants to know what governs them and how to state his choice explicitly.

The key is `agentPushNotifEnabled`, a Boolean that lets Claude send a push notification when it judges one worthwhile. While the key is unset, Claude Code uses the value saved to his account, and falls back to `false` if none is saved. Claude Code also reads a value that older versions left in `~/.claude.json`.

Tomás can write it in any settings file: user (`~/.claude/settings.json`), project (`.claude/settings.json`), local (`.claude/settings.local.json`), or the managed settings an organization deploys.

```json
{
  "agentPushNotifEnabled": true
}
```

The key alone isn't enough to receive notifications. The mobile push notification setup steps are required too.